Before running a large set of test prompts against Claude from OpenAI SDK code, a team may ask what rate limits apply. Requests made through Anthropic's OpenAI SDK compatibility layer go to `POST /v1/chat/completions`, but the figures to look up belong to a different path. They are Anthropic's standard limits for the `/v1/messages` endpoint.